An older SDK installation can be the whole reason that cross-session memory for Claude Managed Agents seems unavailable in a Python project. The feature is in public beta, and upgrading to the latest SDK release is the step to take when the client lacks it. The thing to check for is the `client.beta.memory_stores` namespace, home of the methods for memory stores, which are collections of small text documents scoped to a workspace and kept between sessions.